A vice president has just signed on to investigate a manufacturing company her fund may buy. The firm's old template was written for software deals, and she needs a list of what to request from the seller and a way to see what has arrived.

The dd-checklist skill in the Private Equity plugin for Claude generates and tracks comprehensive due diligence checklists ("dd" stands for due diligence). It tailors each checklist to three things: the target company's sector, the deal type, and the complexity. It covers all major workstreams and includes request lists and status tracking, which answers both halves of her problem.

She can use the plugin's `/dd-checklist` command, or write a request like the example in the plugin's marketplace listing: "Generate a due diligence checklist for a mid-market manufacturing acquisition".